**Q: Do `claude-cli://` links respect our corporate launcher? If not, can I turn them off fleet-wide?**

They don't respect it. A Claude Code session opened from a `claude-cli://` deep link starts in a new terminal without your launcher, even when `CLAUDE_CODE_PROCESS_WRAPPER` routes Claude Code's other processes through it.

You can block them for new users only. Set `disableDeepLinkRegistration` to `"disable"` before the user first runs Claude Code, and deep links won't open sessions for that person. The setting doesn't remove a handler that is already registered, so deep links keep opening sessions for any user who has one. Deploy the setting ahead of first use, and treat users with a registered handler as still able to open unwrapped sessions this way.